Ravi's tutoring app sends Claude the same long set of instructions at the start of each exchange. Students often pause for fifteen or twenty minutes to work a problem, and he wants the saved copy of that prompt to outlast the break.

Prompt caching on the Anthropic API has a time to live (TTL), the period a cached prompt lasts. The standard TTL is 5 minutes, shorter than his students' pauses. With extended prompt caching, announced in public beta on May 22, 2025, developers can choose between that standard 5-minute TTL and an extended 1-hour TTL, which is 12 times longer. The 1-hour option comes at an additional cost. Ravi can stay with 5 minutes or opt for the 1-hour TTL, which would cover a twenty-minute pause, and pay the extra amount.